The Firebase plugin, listed in the Claude plugin marketplace at claude.com/marketplace/plugins/firebase, is a Google Firebase MCP integration. It connects Claude Code directly to Google Firebase. With it installed, a developer can build and manage a Firebase backend from the same development workflow used for writing code, and the listing describes its purpose as backend management for Firebase projects.